Suppose you want Claude Code's Opus-for-planning, Sonnet-for-execution mode in a long session, and the `opus` and `sonnet` aliases lack a 1M context window by default in your setup. You can request that window, with one caveat: once the conversation exceeds 200K tokens, Sonnet does the planning regardless. The model value to set is `opusplan[1m]`, which you can do by typing `/model opusplan[1m]`.